**When a new AI model launches, I look at its published scores to decide whether to switch. Why would I bother making my own test?**

Public scores say little about your own work, and new models come out often, so the question keeps returning. For that reason the Claude Academy course AI Fluency for Scientists (beta) recommends building your own benchmark, which is a repeatable way to measure whether AI is getting better at the tasks you care about. With it, you can tell in minutes whether a new model is better at your work. The course also has you decide in advance what you will do when a model does improve. The benchmark that learners build in the course has five tasks.